Late on a Friday, a startup founder named Elin realizes she invited the wrong person to her organization. The invitation is still unaccepted, she has its ID, and she wants a single terminal command instead of a program.

One curl call to the Claude API's Delete Invite endpoint removes a pending invite:

```bash
curl https://api.anthropic.com/v1/organizations/invites/$INVITE_ID \
    -X DELETE \
    -H 'anthropic-version: 2026-10-21' \
    -H "Authorization: Bearer $ANTHROPIC_API_KEY"
```

Elin sets two shell variables first: `INVITE_ID` holds the ID of the Invite, and `ANTHROPIC_API_KEY` holds her API key. The `-X DELETE` flag selects the HTTP method. The key travels as a bearer token in the `Authorization` header, after the word `Bearer`. The `anthropic-version` header is optional on this endpoint. A 200 response with `type` set to `"invite_deleted"` tells her that the deletion succeeded.